A worksheet adapted for students below proficiency level can carry extra help without telling those students that less is expected of them. When Claude builds tiered lesson materials with the `k12-lesson-differentiation` skill, the supports on a below-tier page have to read as the ordinary design of the task, and nothing in the wording may announce them or suggest a lower bar. The skill's output contract, the file `references/output.md` in the `anthropics/k12-teacher-skills` repository, calls this requirement "asset framing."